**The reasoning behind the programme at Code with Claude London: Extended**

Anthropic positioned Code with Claude London: Extended, dated 20 May 2026, by contrast with its main developer event. Code with Claude was described as "where you hear what's new," and Extended as "where you see it in the wild." Each of the three tracks at Extended applied that idea differently.

The Builder stage rested on a claim about who can make software. In Anthropic's view, a CS degree or an engineering team is no longer required to ship a real product; what a person needs is a problem they understand and the will to solve it. The stage was accordingly given over to working demos, real code and the techniques used in each case.

The Founder stage took up the question that follows from that claim. If anyone can build, Anthropic reasoned, then the founder's advantage comes from knowing what to build and sticking with it. Speakers were founders and technical leaders at startups built on Claude, and their subjects were the bets they had placed, the road from prototype to first revenue, and the judgement calls made along the way.

The workshops were the hands-on track. Anthropic adapted them from the sessions it uses to train its own technical staff. The described sequence began with shipping a first managed agent, then added memory, then covered writing evals (evaluations) that move the score and composing multi-agent systems, and ended by putting everything to the test in a live agent battle.